**New server, first time running a self-hosted Claude Managed Agents worker. If I pass `workdir="/workspace"` in Python, can I leave the folder to be made later?**

No, create it first. The working directory, `/workspace` in your case, has to be in place before the worker starts. On a new host, that means two setup tasks: make the directory, then grant write access to the user account that runs the worker.

After both are done, start the Python SDK's `EnvironmentWorker` with `workdir="/workspace"`. macOS is a special case in this beta's setup, because `mkdir` can't create `/workspace` on its read-only root volume. There, you create `~/workspace` and pass its full path.